At a regional newspaper, developer Henrik is documenting the newsroom's research agent. He wants to know where the links that it may open can come from, but the field he looks up comes back empty, and he wonders whether that blocks everything.

It means the opposite. Henrik is using the `anthropic_beta_bedrock_agent` data source of the Anthropic Terraform provider (public beta), which retrieves a Managed Agents agent on Amazon Bedrock. Its read-only attribute `tools.agent_toolset_20260401.configs.web_fetch.url_sources` says which sources contribute URLs that the `web_fetch` tool may fetch. The schema states: "Null when not set, which allows every source."

The attribute is always in the object form, with three nested attributes: `client_tool_results` for custom tools' results, `server_tool_results` for results of the `web_search` and `web_fetch` tools, and `user_input` for URLs in the text of user messages. Henrik records the null value as every source being allowed.